A freelance bookkeeper has been handed a folder that a colleague says teaches Claude their month-end process. She opens it and wants to know what each piece is for.

According to the create-cowork-plugin skill in Anthropic's knowledge-work-plugins repository, a Claude Cowork plugin is a self-contained directory that extends Claude's capabilities with skills, agents, hooks and MCP server integrations. The skill gives this layout, relative to the plugin's root folder:

- `.claude-plugin/plugin.json`: the plugin manifest, marked as required.
- `skills/`: one subdirectory per skill, each holding a `SKILL.md` and a `references/` folder.
- `agents/`: subagent definitions as `.md` files.
- `.mcp.json`: MCP server definitions.
- `README.md`: the plugin's documentation.

A skill called `skill-name` therefore appears as `skills/skill-name/SKILL.md` next to `skills/skill-name/references/`. The bookkeeper can start with `README.md` for documentation and then read each `SKILL.md`.